# Two encrypted connections compared: the gateway's front door and its database

The Terraform module that deploys the Claude apps gateway on AWS ECS Fargate (`examples/gateway/aws/terraform` in `anthropics/claude-code`) applies TLS wherever a connection terminates. That happens in two places: at the internal Application Load Balancer (ALB) that developers reach, and at the store, an RDS for PostgreSQL instance in private subnets.

| | Developer to ALB | Gateway to store |
|---|---|---|
| Setting | Listener policy `ELBSecurityPolicy-TLS13-1-2-2021-06` | `sslmode=verify-full` in the connection |
| Certificate material | The operator's ACM certificate | The RDS CA bundle baked into the image |
| Enforcement on the receiving side | TLS 1.0 and 1.1 are excluded | `rds.force_ssl=1` requires TLS on the server |

The developer-facing connection depends on work that the operator does outside the module. An ACM certificate can't be carried by the ALB's own `*.elb.amazonaws.com` name, so after the apply the operator aliases the host of `public_url` in `gateway.yaml` to the ALB in a Route 53 private hosted zone. The outputs `alb_dns_name` and `alb_zone_id` supply the alias target. Network reach is limited as well: the ALB's security group admits only `corporate_cidr` on port 443, and on-premises access needs existing routing into the VPC through Direct Connect or VPN. The operator or network team owns that routing, and the module does not create it.

The store connection gets its trust anchor at build time. The CA bundle, `rds-global-bundle.pem`, is downloaded before the docker build and copied into the image, where `verify-full` checks the database against it.